On Amazon Bedrock, Claude Sonnet 5.6 uses the model ID `global.anthropic.claude-sonnet-5-6`. That ID is meant for the `bedrock-runtime` endpoint, which serves the `InvokeModel` and `Converse` APIs. Code that calls the `bedrock-mantle` endpoint should look at that endpoint's supported models; if Claude Sonnet 5.6 is not among them, the code should call `bedrock-runtime` instead. Before making that endpoint change, confirm support for each feature the application uses, token counting being one example.